A scheduler at a gearbox plant is in a hurry. Material for a job has just arrived, and he types "release MO 4001015937" to Claude, hoping the job will reach the floor before the shift starts.

Releasing an order is a write to Infor M3, the plant's ERP system, and the Claude for Manufacturing plugin's skills never call M3 write transactions, even with approval. The plugin's ERP connector file uses this exact request as its example and prescribes two things. First, the skill produces a draft of the change for a person to make in M3. Second, it says that nothing was changed. The manufacturing order (MO) stays as it was until the scheduler, or a colleague, enters the release in M3. The same handling applies to other M3 writes, such as approving a purchase order or changing an item price.